`sse_keepalive_ping_interval_seconds` belongs under `litellm_settings` in the configuration file of a LiteLLM proxy, with the value `15`. It addresses a problem on LiteLLM's OpenAI-format routes, such as `/chat/completions`, which drop the empty events that the Claude API streams while Claude thinks and so can let long thinking time out. The setting is one of three alternatives. The others are a higher client timeout and LiteLLM's `/v1/messages` route.